**`add_results` and additional user messages**

`add_results` puts tool results into `messages` in the reference Python async tool loop for the Claude Messages API. It expects the last message to hold only results, and it rebuilds that message. That suits a program that sends a single user message, at the start:

```python
from anthropic.types import MessageParam

messages: list[MessageParam] = [{"role": "user", "content": "Run the tests of the api package and tell me what failed."}]
```

To accept more messages, store the user's text apart from the results. Have `add_results` build each `user` message, with the text after the results.